# How to confirm prompt cache hits in each Claude SDK

These steps verify that a Claude API request with a `cache_control` breakpoint is reusing its cached prompt prefix.

**1. Send the same request twice.** The first call is expected to write the prefix to cache, and the second is expected to read it.

**2. Read the cache-read count from the second response.** The accessor depends on the SDK language:

| Language | Accessor |
|---|---|
| Python, TypeScript, Ruby, Rust | `response.usage.cache_read_input_tokens` |
| PHP | `$message->usage->cacheReadInputTokens` |
| Go, C# | `resp.Usage.CacheReadInputTokens` |
| Java | `.usage().cacheReadInputTokens()` |

**3. Compare it with the two neighboring fields.** In the API's `usage` object, `cache_read_input_tokens` counts tokens served from cache, which are billed at a discount that varies by model. `cache_creation_input_tokens` counts tokens newly stored by this request, which cost roughly 1.25× the normal rate. `input_tokens` counts those processed uncached at full price.

**4. Investigate a count that stays at zero.** When repeated requests are meant to share a prefix and none of them reads from cache, a silent invalidator is present: something that changes the prompt's bytes without causing an error, such as a timestamp or a reordered JSON key. Capture the rendered prompt for two requests and diff the bytes to find it.

**5. Make the check repeat.** A result from setup day says nothing about later versions of the code that assembles `tools`, `system` and `messages`. Look at the numbers again after each change to that code. Better still, turn steps 1 and 2 into an integration test asserting `cache_read_input_tokens > 0` on the second identical request, or put monitoring on the `usage` fields.